**Should session data in a Zoom Contact Center web integration be keyed by the engagement, and cleared when the engagement ends?**

Yes on both counts, according to the partner-built Zoom plugin for Claude. The state strategy in its Contact Center web reference, "Web Lifecycle and Event Model", has three rules:

- Key all session data by `engagementId`.
- Keep event handlers re-entrant and idempotent.
- Treat the `end` status as the cleanup boundary.

Your question covers the first and third rules. The second concerns the handlers themselves. A re-entrant handler can safely be invoked again before an earlier invocation has finished, and an idempotent handler leaves the same result whether it processes an event once or several times. Note that the first rule applies to all session data, not just part of it.